**Q: I passed a course on academy.claude.com and got my badge, so that means I'm Claude certified, right? A colleague mentioned an exam and now I'm confused.**

Those are two separate things. What you earned is a Claude Academy completion badge, which is free and comes from passing a course's quizzes on academy.claude.com.

The Claude certification exams your colleague mentioned belong to a different program, one that is paid and proctored. Pearson delivers the exams, and the resulting credential is issued through Credly rather than by Academy. That program is open only to companies in Anthropic's partner program, through the partner training site.